"Themes to Watch" and "Recent News & Developments" are two bulleted lists on page 2 of the S&P Global earnings-preview-single skill's report, each with 3-5 items. Themes to Watch is forward-looking: what management needs to deliver on, what could surprise, and what the bears are focused on, in 1-2 sentences per theme at most. Recent News & Developments gives material news from the last 60 days, one line each, with date, headline and a brief impact assessment. Only items that could affect the upcoming earnings print or guidance belong there.